# Planning a bulk job around Claude Tag API rate limits

The Claude Tag API, a beta that lets Claude Enterprise organizations manage Claude Tag in Slack, meters each organization with two budgets. A budget permits a burst of requests and then refills steadily.

| Budget | Methods | Burst | Refill |
| --- | --- | --- | --- |
| Reads | `GET` | 120 | 2 per second |
| Changes | `POST`, `DELETE` | 60 | 1 per second |

**Would more keys help?** No. Every key in the organization draws on the same pair of budgets. The pair is independent of the organization's other Admin API limits.

**Do you need one channel or many?** For one, add `slack_channel_id` to the channel list request. That looks up the single channel without paging. Any cursor or valid `limit` you send is ignored, and no cursor comes back.

**How should the job track its pace?** Read `anthropic-ratelimit-requests-limit`, `anthropic-ratelimit-requests-remaining` and `anthropic-ratelimit-requests-reset`. They describe the budget that the request was checked against and appear whatever the status. Allow for their absence on requests refused before the check: a wrong key, scope or header, an organization without the API (`404`), or an access error for an organization that isn't enabled for changes or has a restricted compliance configuration.

**What if the job hits a limit?** The API answers `429 Too Many Requests`. Wait as many seconds as `retry-after` specifies, then resend. A job that sets up channels can also meet a `429` caused by Slack's own rate limits, and the same wait applies.